**Code review: a CI check for preserved thinking that fails too often**

The change under review adds a Python test against the Claude API with `claude-opus-5-6`. It checks that the app never alters content before a thinking block (the prefix check). Requests go through `client.beta.messages.create` with the beta `thinking-binding-controls-2026-08-01` and `prefix_mismatch_behavior` set to `"drop_block"`. The submitted assertion:

```python
assert not response.input_transformations
```

**Comment 1: the assertion is too broad.** Sessions that switch models will trip it with no bug present. A `thinking_dropped` entry with `model_binding_mismatch` only means that the new model can't read blocks from the producing model, and the app should keep sending the full conversation. `organization_binding_mismatch` means a different account produced the block. Neither is ours to fix. Filter on the reason:

```python
entries = response.input_transformations or []
failures = [e for e in entries
            if getattr(e, "reason", None) == "prefix_binding_mismatch"]
assert not failures
```

This version also passes over reasons we don't recognize, and unknown types should be ignored as well.

**Comment 2: what a failure means.** `prefix_binding_mismatch` tells us that the content ahead of the block no longer matches what the block recorded, so our code changed something. With `"drop_block"` the type is `thinking_dropped`. The type `thinking_mismatch_allowed`, where the block is read unchanged and billed, arises only with the setting unset, on some models.

**Comment 3: prove the test can fail.** Add a session that sends a `system` prompt on the third request alone, and check that the thinking blocks after the change are listed. If no entries appear, verify that the history contains a thinking block.

**Comment 4: streaming path.** For streamed calls, read the array from `message_start`'s `message`, and after a mid-stream fallback use the one in the final `message_delta`.